Suppose you want to see every model request and every tool use that Claude Platform runs for you, but you don't want to edit your application to get that view. The Claude API can generate those records itself, as spans, and they show up in the observability platform you use. Both Messages API requests and Managed Agents sessions can be traced this way. The feature that provides this is the Claude API's OpenTelemetry export.